Every time a teacher types a follow-up request, a quiz-building app spins up a fresh agent session, because its developer found no "continue" call to use.

Claude Managed Agents (in beta, under the `managed-agents-2026-04-01` header) needs no separate call for that. Communication with a session happens through events, and a single event type, `user.message`, both starts the agent's work and continues it. The app sends the follow-up to the session it already has. In Python:

```python
client.beta.sessions.events.send(
    session.id,
    events=[
        {
            "type": "user.message",
            "content": [
                {"type": "text", "text": "Add five harder questions on fractions"},
            ],
        },
    ],
)
```

`events` is a list, and the message's `content` is a list holding the text block. To watch the reply, the app opens the session's event stream before sending, since a stream delivers only events emitted after it opens.